**`/plugin disable` turns off hipaa-default, right?**

No, `/plugin disable` does not turn off Claude Code's `hipaa-default` mod, the built-in plugin for organizations under HIPAA. The one switch is the entry `"cc-plugin-hipaa-default@builtin": false` under `enabledPlugins` in managed settings:

```json
{
  "enabledPlugins": {
    "cc-plugin-hipaa-default@builtin": false
  }
}
```

The location matters as much as the entry. Only managed settings honour it for this mod. Putting the same line in any other settings file, such as a person's own settings, leaves `hipaa-default` on.